Two teams at a logistics company want opposite things. The route planning team runs Claude Opus 4.5 and would like old reasoning dropped to free up space in long sessions. The dispatch team runs Claude Haiku 4.5 and would like earlier reasoning to remain in the conversation.

Each team is up against its model's default for thinking blocks, which hold the reasoning Claude generates when thinking is enabled. The Claude API keeps previous thinking blocks by default on Claude Opus 4.5, where they count toward the context window like other input tokens. On Claude Haiku 4.5 it strips them automatically when they are passed back.

Thinking block clearing serves both teams, because it overrides the per-model default in either direction. Route planning can use it to strip blocks that would be kept, and dispatch can use it to keep blocks that would be stripped.